To keep requests small, the developer of a lock-picking puzzle app planned to send only a confirmation after patching `primes.py`, leaving out Claude's own turn and the tool list.

A follow-up call for Claude's text editor tool carries more than that. In the Python SDK, `messages` runs in order: earlier messages, the `assistant` turn with its `text` and `tool_use` blocks, then the `user` turn with the `tool_result`. The same `tools` definition goes in again.

```python
response = client.messages.create(
    model="claude-opus-5-6",
    max_tokens=1024,
    tools=[{"type": "text_editor_20250728", "name": "str_replace_based_edit_tool"}],
    messages=[
        # Previous messages...
        {
            "role": "assistant",
            "content": [
                {"type": "text", "text": "I found the syntax error in your primes.py file."},
                {
                    "type": "tool_use",
                    "id": "toolu_01PqRsTuVwXyZAbCdEfGh",
                    "name": "str_replace_based_edit_tool",
                    "input": {
                        "command": "str_replace",
                        "path": "primes.py",
                        "old_str": "    for num in range(2, limit + 1)",
                        "new_str": "    for num in range(2, limit + 1):",
                    },
                },
            ],
        },
        {
            "role": "user",
            "content": [
                {
                    "type": "tool_result",
                    "tool_use_id": "toolu_01PqRsTuVwXyZAbCdEfGh",
                    "content": "Successfully replaced text at exactly one location.",
                }
            ],
        },
    ],
)
```

The `text_editor_20250728` type is for Claude 4 and later models.